**Adding a detector file to the fraud-detection skill**

A detector in the fraud-detection skill, part of the healthcare plugin in Anthropic's anthropics/healthcare GitHub repository, is a single JavaScript file at `scripts/dNN-<slug>.js`. Detectors are the skill's deterministic checks over claims data. The file exports an object called `detector` with this shape:

```
detector = {id, tier, scheme, label, cat, needsJudgment, link?, run(claims, ctx)}
```

The `link` field is optional, as the question mark indicates. The `run` function takes the claims and a context object named `ctx`.